**Not re-explaining who is on the team**

A theater producer has told Claude several times who her stage manager is, which show is in rehearsal and that she likes schedules as tables. She would like those details to carry over without maintaining a briefing note herself.

Memory is the Claude feature for this. It is what Claude remembers about a user across conversations, such as their team, their projects and how they like to work. It fills in as she goes, building up from ordinary use.

If Memory isn't on yet, she turns it on in Settings. She can read it at any time to see what Claude remembers, and she can edit it at any time too. When a new stage manager joins for the spring show, she can update that detail in Memory herself.